An assistant principal reviews differentiated math plans before observations. One plan says only that the teacher will "monitor students," and nothing covers early finishers or likely errors. She wants a checklist of what a complete plan contains.

Rule R5 in the math reference of Anthropic's `k12-lesson-differentiation` skill requires four elements in every differentiated lesson Claude produces. The formative check is a tiered exit ticket or mid-lesson prompt, explicitly not "monitor students," and it appears in the teacher plan and each level's worksheet. The anchor activity is a standard-aligned task for early finishers. Flexible-grouping language goes in the teacher plan. Per-level misconception notes, also in the teacher plan, give the error pattern, a teacher prompt and a small-group signal, drawn from the Learning Commons Knowledge Graph when it is available.

The plan on her desk falls short on at least three of the four.